**Q: How long is the Claude Academy tool use course, and do I get a badge just for clicking through it?**

"Tool use with the Messages API" on Claude Academy has 9 lessons and takes about 1.5 hours. Eight of those are main lessons, each devoted to one problem that appears once basic tool use works, and most of them open with a short video.

Clicking through isn't enough for the badge. The course includes one graded quiz, and you earn the completion badge by passing it. You don't write code on the page during the lessons, so the time goes to watching, reading, and taking the quiz.